# Troubleshooting: Claude's account settings say to contact support for deletion

**Situation.** You want to delete your Claude account, and your account settings include a note that you need to contact Anthropic's team.

**Explanation.** The usual way to delete a Claude account is to do it yourself, either on the web at claude.ai or in one of the two mobile apps, Claude for iOS and Claude for Android. In some scenarios, however, the deletion has to go through Anthropic's support team. Your account settings are where you find out whether your account falls into one of those scenarios, because the requirement is noted there when it applies.

**Resolution.**

1. Read the note in your account settings to confirm that support is required for your account.
2. Check whether more than one Claude account is associated with your email address.
3. Contact Anthropic's support team and ask for the deletion.
4. If several accounts share the email address, state exactly which of them you want deleted. For example, a person with two accounts under one address who wants to keep one of them names the account to be removed.

**Before you send the request.** Deleting a Claude account can't be reversed. You lose access to the conversations, projects and other saved data in that account, so be sure about which account you name.